**Q: We run everything through Amazon Bedrock. Does that rule out Claude Managed Agents and its session threads, or is it a Claude API exclusive?**

It isn't exclusive to the Claude API. Session threads, the separate threads in which each agent of a multiagent session works, are part of Claude Managed Agents, and Managed Agents is offered on four platforms: the Claude API, Amazon Bedrock, Claude Platform on AWS, and Claude Models on Google Cloud (Anthropic managed). Bedrock is therefore covered.

The status is beta on all four, Bedrock and the Claude API alike. The beta header for the feature is `managed-agents-2026-04-01`.